**I'm new to Claude Code plugins. If I install one myself, does it run at the same level as the ones my company sets up? And why would something like sec-default be needed?**

No, yours runs at a different level. Function hooks give every plugin a say on every event, in chain order, and the plugins a person installs sit in the user tier. That tier lies beneath the organization's prepend tier and above its append tier. The sec-default mod exists because some things an organization sets, such as its classic hooks, managed CLAUDE.md and rules, settings and MCP allowlist, were never within reach of a person's plugin before function hooks. Seated outermost, sec-default keeps those out of the user tier's reach.